Priya starts a long refactor with Claude Code on her office desktop, then has to leave for the train. She wants to keep steering the work from her phone instead of waiting until tomorrow.

Remote Control fits this need. It is a Claude Code feature that connects claude.ai/code, or the Claude app for iOS and Android, to a Claude Code session running on her own machine. A task begun at the desk can continue from a phone, a tablet or a browser on another computer.

In her project directory she runs:

```bash
claude remote-control
```

The process displays a URL for connecting from another device, and pressing spacebar shows a QR code for her phone. Remote Control is available on Pro, Max, Ultra, Team and Enterprise plans, not with API keys. Her desktop must stay on with the `claude` process running.